Services on a user's LAN can become reachable from a sandboxed process when the network policy holds a wildcard entry for a domain whose DNS someone else controls, because names under it can be aimed at private addresses. Anthropic Sandbox Runtime (srt) checks what allowed hostnames resolve to before dialing directly, yet private ranges beyond loopback, link-local, the host's own addresses and IPs from `deniedDomains` fall outside that check until they are named. The place to name those ranges is `deniedResolvedAddresses`.